More than 1,000 small business owners and operators, roughly 100 owners per hands-on session, used Anthropic's workshops to work on their own businesses. Every stop combined two parts: training in AI fluency and time in Claude Cowork automating something real. Those figures come from Lina Ochman's September 10, 2026 account of the program, which Anthropic called the Claude SMB Tour.